**Allow local MCP servers** is a switch in the Enterprise Admin Console. When an administrator turns it off, users of Claude Code v2.1.335 or later who run `claude mcp list` are shown this message:

```
Your organization blocks MCP servers that run on this computer unless your admin allows them.
```